Setting `streaming` to `"passthrough"` inside Claude Code's `sandbox.credentials.sigv4` makes the sandbox proxy forward aws-chunked streaming uploads instead of failing them itself. This applies to uploads signed with a masked AWS pair's placeholder access key ID. The proxy can't re-sign these uploads, so the tool receives AWS's own rejection. Put the following in user or managed settings:

```json
{
  "sandbox": {
    "credentials": {
      "sigv4": {
        "streaming": "passthrough"
      }
    }
  }
}
```